**Q: Citation formats in the Clinical Trial Forecast skill?**

There are four, all bracketed and placed inline, and Anthropic's Clinical Trial Forecast skill (anthropics/life-sciences repository) requires every fact to carry a citation:

```
[NCT01234567]
[PMID 12345678]
[DOI 10.xxxx/yyyy]
[URL https://...]
```

The first is an NCT id, which identifies a trial on ClinicalTrials.gov. The second is a PubMed id, the third a DOI and the fourth a URL. Registry facts cite the NCT id, so a detail taken from a trial's registry record is followed by that trial's id in brackets.